**Q: Ideation phase of the Bio-Research plugin's problem selection workflow: what happens, and what do I end up with?**

Ideation is Phase 2 of the complete workflow laid out in Skill 9 of Anthropic's scientific-problem-selection skill. It uses Skill 1 and takes about 1 week. After establishing your context and constraints, you work through relevant intuition pumps (the skill's term for its ideation exercises), avoid common ideation traps and generate 2-3 project ideas. A preliminary literature search calibrates scope, and you then select the most promising idea.

The phase delivers a 2-page Problem Ideation Document with the core idea and initial analysis, a list of 10-15 key papers, and a preliminary assessment of novelty and feasibility.